Business checks in Anthropic's Verification Portal carry a special instruction for government agencies. The portal is Anthropic's site for applying to programs, including Enterprise Frontier Safeguards (beta). If it asks your agency for a business check during that application, leave the check unstarted for now. Ask your Anthropic account team, or contact support through https://support.claude.com/en/articles/9015913-how-to-get-support, before you begin it.